Reviewing a pull request for a fitness-coaching backend, a senior developer sees two similar strings, one with hyphens in the date and one without, and flags it as a typo. The change lets a quick model ask a stronger one for planning help.

Both strings are correct. Claude's advisor tool, which lets an executor model consult an advisor model mid-generation, uses two identifiers with different date formats:

- The beta header is `advisor-tool-2026-03-01`. The tool is in beta, so requests must include it.
- The tool type is `advisor_20260301`. It goes in the `tools` array of a Messages API request, along with the name `advisor`.

In the Python SDK, the two land in separate arguments of `client.beta.messages.create`:

```python
betas=["advisor-tool-2026-03-01"],
tools=[
    {
        "type": "advisor_20260301",
        "name": "advisor",
        "model": "claude-opus-5-6",
    }
],
```

The `model` field names the advisor.